**Q: Best time of day to send outreach? My list mixes trades, offices, shops and clinics.**

The outreach-composer skill in Anthropic's Small Business plugin says to send when the recipient reads, not when it is convenient to queue. Its recommended windows depend on the audience:

- **Trades and field services:** 6–8 am, or after 5 pm.
- **Office and professional services:** 8–10 am, Tuesday to Thursday.
- **Retail and hospitality:** mid-morning, avoiding weekends entirely.
- **Healthcare practices:** early morning, before the clinic opens.

For every audience, the skill advises avoiding Monday morning and Friday afternoon, because messages sent at either time do not get read.